**Briefing: Epic's Internal Adoption of AI and Claude Code**

**The company.** Epic is the healthcare technology company behind MyChart. Over 195 million patients around the world use MyChart to access lab results, schedule appointments, communicate with their doctors, and more. Anthropic's customer page lists Epic as a large healthcare company in North America that uses Claude Code.

**The occasion.** At Anthropic's event "The Briefing: Enterprise Agents", leaders from some of the world's largest organizations described how they were scaling AI adoption. Seth Hain, Epic's SVP of R&D, sat down there with Jonathan Dahlberg, head of Anthropic's applied AI team. They covered how Epic was deploying AI, what had surprised the company, and what was ahead for healthcare in 2026.

**How use spread.** Hain called adoption "a very natural progression", because Epic gave everyone the ability to explore AI. Pockets of learning often began with one person and moved to teammates and neighbors. He credited Epic's in-person culture, where quick ideas get traded in the break room or hallway. Epic went on to create internal tools showing who was using AI and what they were doing with it, so others could adopt it quickly.

**Who uses it.** According to Anthropic's Q&A with Epic, over half of Epic's Claude Code usage came from non-developers. Hain's view was that people on the ground have the best ideas and need room to explore openly how AI works, including applying tools like Claude Code to their own workflows.

**One case.** Hain described a pharmacist at Epic, a friend of his, who used AI to build a full prototype of new functionality he wanted in MyChart. The prototype showed the idea interactively, going beyond slides or written documentation, and became a quick link that colleagues explored and iterated on together.